An agency developer typed `descripton` in a plugin's catalog row. Claude Code loaded the catalog without complaint, and she only noticed the slip weeks later.

Claude Code ignores unknown keys in `marketplace.json` and doesn't reject them, so typos load silently. `claude plugin validate <path>` surfaces them with the Warning `Unknown field 'x'. Claude Code ignores it at load time.` It checks keys at the top level, under `metadata`, in an entry, and under an entry's `relevance`.

The same command warns when certain entry fields have the wrong type. Each of these must be an object, or it is ignored at load time:

- `relevance` is an object containing topic and signals.
- `metadata` is a free-form object.
- `experimental` is an object containing component declarations.

All of these messages are Warnings, so she reads the whole output and not only the Errors, then corrects the key to `description`.